**Breaking the setup into tickets**

Lars, a project manager, has to plan the work of connecting Claude in GitHub to his company's cloud account. Repository admin rights, cloud permissions and Claude model access are already arranged, and he needs to know what remains to be built.

Beyond those prerequisites, setting up Claude Code GitHub Actions with Amazon Bedrock, Google Cloud's Agent Platform or Microsoft Foundry means creating four things, in this order:

1. **A GitHub identity**, through which the action pushes commits and posts comments.
2. **The cloud-side trust configuration**, which makes the cloud accept the OpenID Connect (OIDC) token that GitHub issues to the workflow.
3. **The repository secrets** for the provider, plus two app secrets if a custom GitHub App was created.
4. **The workflow file**, such as `.github/workflows/claude.yml`.

Lars can file one ticket for each item.